**Components of MCP tunnel release 3.0.0**

Release 3.0.0 of the Claude Enterprise MCP tunnel stack has three components, one chart and two images, and each carries its own version number.

| Component | Name | Version |
| --- | --- | --- |
| Helm chart | `tunnel` | `3.0.0` |
| Proxy image | `tunnel-gateway` | `v1.0.0` |
| Tunnel client image | `tunnel-client` | `v0.4.9` |

Only the chart's version matches the release number.